Requests such as "weekly ad review", "ad funnel", "VAST error breakdown", "ad health check" or "ad ops report" call for a snapshot-style report on ad operations for a given Bitmovin Analytics license. Within the Bitmovin plugin listed in the Claude marketplace, the skill designated for those requests is `bitmovin-observability-ad-report`.